Most of what Jonas's deployment agent does runs fine inside the sandbox, but now and then a step needs the real machine. He would rather not switch sandboxing off for the whole session.

In the TypeScript Agent SDK, `allowUnsandboxedCommands` in the `sandbox` option handles this case. When it is enabled (the default is `true`), the model can request to run a command outside the sandbox by setting `dangerouslyDisableSandbox: true` in the tool input. Claude Code then evaluates permissions for that request.

```typescript
sandbox: { enabled: true, allowUnsandboxedCommands: true }
```

A command that runs with `dangerouslyDisableSandbox: true` has full system access. Jonas therefore needs `canUseTool`, the handler in the `query()` options that returns an allow or deny decision for a tool call, to validate these requests carefully. Some requests skip that handler, such as ones an allow rule approves.